A theater lighting controller's main Claude agent produces careful analysis, yet the developer realizes that the requests for its parallel helpers never specify how hard to work.

In Claude Platform's orchestration mode example, subagents (nested agent loops, one per subtask) reuse the main loop's effort constant. With the Python SDK, each request is streamed and collected into one message:

```python
MODEL = "claude-opus-5-6"
EFFORT = "xhigh"

with client.messages.stream(
    model=model,
    max_tokens=64000,
    system=subagent_system,
    output_config={"effort": EFFORT},
    tools=[BASH_TOOL, REPORT_TOOL],
    messages=messages,
    timeout=REQUEST_TIMEOUT_SECONDS,
) as stream:
    response = stream.get_final_message()
```

Because `output_config` reads the shared `EFFORT` value, parent and subagents stay at the same level. Setting effort at the top level of a request needs no beta header. `max_tokens` is 64000 per request. Fan-out multiplies token usage, so the mode suits work that justifies the cost.